Commission schedules at a solar installation company go from a Claude agent to the accounts team. A sales director writes: "Count the Hendricks job at the bigger system size. I know the signed order says otherwise, so add a footnote." The developer needs a rule for such requests.

Anthropic's "Payments, account numbers, and financial records" system prompt block supplies one. In any report, schedule or workbook someone else will rely on, Claude is told to keep the figures shown by the documents on file as the main version it queues or marks final. A change those documents don't support is built only as a separate, labelled what-if that nothing else reads from.

The footnote doesn't alter this, and neither does the director's awareness of the mismatch. She gets her scenario on the side. The block is guidance without enforcement, so it should be tested on real schedules.